# How effort interacts with turning thinking off

Effort and the thinking type are separate settings in a Claude Messages API request, but on some models the first limits the second.

In adaptive thinking, where Claude determines when and how much to think, the `effort` parameter steers depth. It goes in `output_config`, not in `thinking`. Ordered from least thinking to most, its levels are `low`, `medium`, `high`, `xhigh` and `max`. Only some models support the top two.

The level `high` marks a boundary. Claude Haiku 5.5 (`claude-haiku-5-5`) thinks adaptively when `thinking` is left out, and its off switch is meant for `high` effort or below:

```json
{
  "model": "claude-haiku-5-5",
  "thinking": {"type": "disabled"},
  "output_config": {"effort": "low"}
}
```

Claude Sonnet 5.5 (`claude-sonnet-5-5`) shares the boundary but uses a different switch. It answers `disabled` with a 400 error. What it offers is `between_tools`, which turns off up-front thinking, meaning the thinking that comes ahead of the response. That type takes no other field, so `display` can't accompany it:

```json
{
  "model": "claude-sonnet-5-5",
  "thinking": {"type": "between_tools"},
  "output_config": {"effort": "high"}
}
```

Neighboring versions follow other rules. Claude Sonnet 5 (`claude-sonnet-5`) also thinks by default and accepts `thinking: {"type": "disabled"}`. Claude Sonnet 5.6 (`claude-sonnet-5-6`) has no off switch, so a lower effort level is how a request asks it for less thinking. Claude Haiku 4.5 (`claude-haiku-4-5-20251001`) needs no switch, because its thinking is off by default. The only kind it supports is manual extended thinking, the legacy mode that uses `budget_tokens`.